**Create Federation Issuer example: the `github-actions` issuer**

Create Federation Issuer, the Claude API endpoint `POST /v1/organizations/federation_issuers`, is illustrated with GitHub Actions as the OIDC issuer to be trusted for workload identity federation. The example body is:

```json
{
  "issuer_url": "https://token.actions.githubusercontent.com",
  "name": "github-actions"
}
```

Here `issuer_url` is the value that a JWT's `iss` claim must match exactly, and `name` is a slug of lowercase letters, digits and hyphens, unique within the organization. The call requires an `org:admin` OAuth access token.